Activity Feed entries for a project's lifecycle, such as `claude_project_created` and `claude_project_deleted`, remain exposed by the Claude Compliance API after the project itself is gone. Use recent ones to reconcile a project ID that returned 404. One kind of deletion leaves no matching entry: when your organization's retention policy removes a project, the feed records no `claude_project_deleted` activity, so a missing deletion event does not prove that the project still exists.